**When I open a new matter in the litigation-legal plugin, will anything remind me to put a hold in place, or do I have to remember that myself?**

There is a prompt for it. According to the `legal-hold` skill in the litigation-legal plugin of Anthropic's claude-for-legal repository, the `/matter-intake` skill checks whether a hold has been issued on the matter. The condition is on the matter's row in `_log.yaml`, the matter log:

```
legal_hold.issued == false
```

If that is the case, `/matter-intake` closes by offering to run `/legal-hold --issue`, the mode that drafts the legal hold notice for the matter. It is an offer at the end of intake, so the hold is not issued automatically, and the `legal-hold` skill asks for confirmation before writing anything.